The claude-tag-oncall plugin is one of the plugins in Anthropic's claude-tag-plugins GitHub repository, and it brings oncall work to @Claude in Slack. It provides six skills: `oncall-init`, `incident-init`, `incident-investigate`, `incident-sitrep`, `incident-postmortem` and `oncall-handoff`. Between them they cover one-time team setup, the first message in a new incident channel, investigation and alert triage, status reports during a live incident, the write-up after mitigation, and the summary at rotation change.